# Test plan for a parser of Claude Tag Bundle events

This plan lists the cases that a parser of `ccr_agent_proxy_profile_updated` should pass. That Activity Feed event records changes to a Claude Tag Bundle while the Compliance API is on. The Claude Tag API is in beta, for Claude Enterprise organizations only.

**Repository cases.** The `github_access_changes` field has one item per GitHub organization whose access changed.

| Case | Expected parser behavior |
| --- | --- |
| Write access changed | Key on `repo_ids_added` and `repo_ids_removed`. Treat `repos_added` and `repos_removed` as labels, because a name can be out of date. |
| Read-only status changed | Use the GitHub IDs in `read_only_repo_ids_added` and `read_only_repo_ids_removed`. |
| A long list was cut | Flag the item when `repos_truncated` (write access) or `read_only_repo_ids_truncated` (read-only) is `true`. |
| `owner/*` entry added or removed | Expect no repositories listed as gaining or losing write access. Compare `previous_access_mode` with `access_mode`, where `all` means `owner/*`. |
| Removed repository has no name | Accept the ID alone. |

The last row happens in two situations. One is an API change in an organization that stores data outside the US. The other is an organization that uses, might use, or couldn't be checked for a customer-managed encryption key.

**Plugin cases.** Write a separate fixture for each state of `plugin_ids_incomplete`:

1. The value is `true`. `plugin_ids_added` and `plugin_ids_removed` might leave plugins out, for example because a list was cut at 100 plugins or a removed entry wasn't a valid plugin ID. The parser should mark the result as partial.
2. The event has no value. It doesn't name the plugins that changed, so the parser must not report "no plugins changed".
3. The value is present and not `true`. The parser reports both lists.